**Entity health checks in the entity-compliance audit**

The health audit of the entity-compliance skill, in the corporate-legal plugin of Anthropic's claude-for-legal repository, applies three entity health checks. Any entity marked `dormant` is flagged for review of whether it should be dissolved, since the skill notes that carrying one costs money in annual fees and registered agent fees and creates ongoing compliance obligations. A `dormant` entity whose `formation_date` is older than 5 years is listed as a dissolution candidate. An entity with no `formation_date` recorded is reported as a data gap.